**A Claude reset that returns only Fable weekly usage**

Suppose a Claude user has spent weekly usage on both Fable models and other models, then redeems a reset offer. The Fable portion of the weekly usage comes back, the portion used on other models doesn't move, and any five-hour limit on the account is refilled in full, including what other models consumed. This split outcome identifies a Fable limit reset, one of the limit reset types that Anthropic occasionally gives to eligible plans.